**Reviewing contract terms before adopting refusal handoff**

Before shipping code that passes refused Claude turns to a second model, a team may want to know which terms apply. Two things govern the capability: the team's agreement with Anthropic (the Commercial Terms of Service are one such agreement) and the part of the Service Specific Terms titled Beta Services. The Beta Services terms apply because the capability belongs to Resumable Messages, a Claude API feature still in beta. Requests opt in by carrying the beta header `resumption-2026-10-08`.